**Why an archived email may be missing from Claude's results**

When Claude can't find an older message through the Microsoft 365 connector, the place where the message is stored matters. Email search reaches the user's primary mailbox, that mailbox's Archive folder, and every shared mailbox available to the user. A message that was moved elsewhere by a retention policy may now sit outside that scope, in the separate mailbox known as the Online Archive or In-Place Archive, which the connector's search leaves out.